Skills, as defined by the skill-development skill in Anthropic's plugin-dev toolkit for Claude Code plugins, are modular, self-contained packages that extend Claude's capabilities by providing specialized knowledge, workflows and tools. The skill-development guidance compares them to "onboarding guides" for specific domains or tasks. In its account, a skill turns Claude from a general-purpose agent into a specialized agent, one equipped with procedural knowledge that no model can fully possess.